**Hiding a session that already shows on your phone**

A Claude Code session from Claude Desktop may already be listed on your phone or at claude.ai/code because Remote Control, the feature that shows local and SSH sessions on other devices, connected it. To get it out of the default session list on those devices, its Remote Control copy has to be archived. Desktop does that along with the session itself, so the step to take is to archive the session in Desktop.